An administrator on a Claude Enterprise plan who wants to see which file-editing tools members use in Cowork can get a per-tool breakdown from List User Activity, `GET /v1/organizations/analytics/users`, called with a `read:analytics` API key. Only successful tool calls are counted. Inside `cowork_metrics`, Write calls appear in `write_tool_count`, Edit calls in `edit_tool_count`, MultiEdit calls in `multi_edit_tool_count` and NotebookEdit calls in `notebook_edit_tool_count`. Until the organization has the file-edit metrics enabled, all four come back as null.